How does Anthropic know that an AWS account really belongs to the company applying? A developer at a warehouse-robotics dashboard vendor wonders whether to email screenshots as proof before asking for unretained requests on Amazon Bedrock.

AWS provides the confirmation. The first AWS CLI step in requesting zero data retention (ZDR) for end customers on Amazon Bedrock turns on outbound identity federation in the account, which lets AWS confirm to Anthropic that the account is yours:

```bash
aws iam enable-outbound-web-identity-federation
```

If AWS returns a `FeatureEnabled` error, outbound identity federation is already on, and the developer can continue to the next step, requesting access. The CLI route requires AWS CLI 2.42.0 or later, a role with the `sts:GetWebIdentityToken` and `sts:TagGetWebIdentityToken` permissions, and an AWS session with at least one hour left.